**Putting together onboarding links for a team that uses Claude Mythos Preview. Should the two streaming guides go in?**

*I mean Anthropic's "Streaming structured outputs" page and the "Streaming strict tool calls" part of Strict tool use.*

Leave them out, or label them clearly as not matching your model. Both describe only models later than Claude 5.5. Neither one covers Claude Mythos Preview, nor models with a version number of 5.5 or lower such as Claude Haiku 5.5 and Claude Fable 5.2. One concrete difference is that structured outputs on these earlier models stream in smaller pieces than on later ones.

Strict tool use, the guide for tools marked `strict: true`, still has something your team needs. Its warning about when to run tool calls applies to all models, Claude Mythos Preview included.